Which print on demand products need better text, and which fixes come first? A Printify seller asking this can have Claude go through the products for standard titles, missing tags, thin descriptions and copied text, and get back a list of what to fix first. This review is the work of `check-pod-products`, a skill in the Print on Demand Listings for Etsy plugin.